**Administrator's handbook: role-related Claude Code tickets**

Two Claude Code login complaints can trace back to roles, and each is handled in a different place by a different person.

| | Anthropic Console | Claude Enterprise |
| :- | :- | :- |
| The user sees | `API Error: 403 Request not allowed` after logging in | `Authorization failed` on the sign-in page |
| What to examine | Whether the account has the "Claude Code" or "Developer" role | The custom roles assigned to the user's groups |
| Who changes it | An admin | An Owner of the Claude organization |
| Where | platform.claude.com/settings/members | claude.ai/admin-settings/roles |

**Console tickets.** Open the Members page and check the person's role. Either "Claude Code" or "Developer" satisfies the check, and you assign one there if it is missing.

**Enterprise tickets.** The full message reads `Claude Code access has not been granted for this account. Contact your administrator.` It appears when the organization has put the person on the Custom role and no custom role attached to that person's groups grants Claude Code. Someone on Custom receives access solely through those custom roles, so tell the user that changing anything in Claude Code will not clear the error.

An Owner has two remedies in the role settings:

1. Give one of the user's groups a custom role that grants Claude Code access.
2. Change the user's role from Custom to a standard one, such as User.

Once the change is made, ask the user to run `claude` and log in again.